Claude Opus 5.6 can use the browser use tool, the toolset for navigating and acting on webpages in an application-run browser, on Amazon Bedrock (bedrock-runtime) and on Claude Platform on AWS through the Messages API. It is missing from the tool's model list for Microsoft Foundry (hosted on Azure). The Opus models that Azure-hosted Foundry does list for the tool are Claude Opus 5.5, Claude Opus 5, and Claude Opus 4.8.